**Checking a captured AI answer against its visible sources**

Text generated by an AI system is not verified fact, and one skill on the Claude marketplace audits such text without assuming that it is. Given a captured AI answer, it examines claim-to-visible-source alignment, meaning whether the claims line up with the sources shown, together with citation status and uncertainty. Automations.app includes it among the 12 independent skills of its AI Search & SERP plugin, under the name `ai-answer-evidence-review`.